**Why the smallest tool edit reaches every turn**

Editing a message midway through a Claude API conversation endangers the thinking after that message. One part of the request, though, comes before all the thinking in the conversation, so a change to it invalidates everything already there. That part is `tools`, the list of tool definitions. On models with preserved thinking, such as Claude Sonnet 5.6, send it identically each time. Adding a tool, dropping one, or polishing one sentence of a description is enough to cause the damage, unless the tool is a deferred one.